**A coworker gave me the discount he gets on cache hits with the Claude API. We use a different Claude model. Can I reuse his number?**

No. The cache-read rate, meaning the price of input tokens served from the prompt cache, differs by model. For every model it is a small fraction of the base input price, but no single fraction applies across all of them, so his figure may not match yours. Look up the rate for your exact model on Anthropic's Pricing page. To estimate savings, apply that rate only to input that is shared and byte-stable across requests. Content unique to each request can never be cached, so a workload that is mostly unique payload will save little whatever the rate is.